**Four mistaken assumptions about Terraform and Claude Managed Agents**

Each of these sounds reasonable, and none holds for the Anthropic Terraform provider.

**"A successful `terraform destroy` removed the memory store."** That fails when someone archived the store outside Terraform beforehand. Terraform stops managing an archived store, so the destroy succeeds while the store and its remaining documents stay. Find the ID by listing stores with `include_archived`, then delete the store through the API.

**"Terraform leaves an agent's notes alone."** Agents edit memory documents during sessions. A configuration that also manages a document's content can overwrite those edits. For a document that agents own, tell Terraform to ignore the content:

```hcl
resource "anthropic_beta_memory" "case_notes" {
  # ...
  lifecycle { ignore_changes = [content] }
}
```

**"Another apply will restart the deployment."** When a run of an `anthropic_beta_deployment` hits a failure that retrying can't fix, such as a deleted vault or an archived environment, the API pauses the deployment. Terraform reports `paused` in the read-only `status` attribute and the cause in `paused_reason`, but it doesn't resume anything. Repair the cause and then unpause the deployment yourself.

**"A skill's display name is a safe edit."** For an `anthropic_skill`, a new `display_name` replaces the skill, and so does a new `name` in `SKILL.md`. Replacement deletes all of the skill's versions. Deletion protection, which is on by default, makes such a plan fail, so turn it off before making either change. The provider reads `deletion_protection` from state, which means turning it off takes an earlier apply.